# True or false: four beliefs about batches in the Claude API PHP SDK

Message Batches let a PHP application submit many Messages requests at once and read the results later. Decide whether each statement holds before reading the answer beneath it.

**"After `create()`, the next step is to read the results."**
False. The sequence on `$client->messages->batches` has a middle step. First `create(requests: [...])` submits the batch, then `retrieve($batch->id)` is polled until `processingStatus === 'ended'`, and after that `resultsStream($batch->id)` delivers the entries.

**"`processingStatus` tells me whether my request succeeded."**
False. That field belongs to the batch and describes its overall progress. A request's own outcome is a separate field on its result entry, `$entry->result->type`, whose value is `'succeeded'`, `'errored'`, `'canceled'` or `'expired'`. A program reads both, at different moments:

```php
$done = $client->messages->batches->retrieve($batch->id)->processingStatus === 'ended';

if ($done) {
    foreach ($client->messages->batches->resultsStream($batch->id) as $entry) {
        echo $entry->customID, ' => ', $entry->result->type, "\n";
    }
}
```

**"A request keyed with `custom_id` is still matched through `$entry->customID`."**
True. Either `customID` or `custom_id` is a valid way to write the key in a request, while the result's property is named `customID`. A third spelling, `customId`, is the trap: it is sent as written, and the request goes out with no `custom_id`.

**"Beta batches mean learning a different set of method names."**
False. `$client->beta->messages->batches` uses the names that the regular namespace uses. What it adds is the `betas:` argument, which both `create()` and `resultsStream()` accept there.